**I work at an accounting firm with many clients on Pennylane. My understanding is that the Claude connector isn't tied to a single company and lets me work across my whole client portfolio. Is that right?**

That is right. Pennylane, the accounting and financial management platform, is used both by SMEs and by their accounting firms, and its connector for Claude allows accounting-firm users to work across every client company in their portfolio. The connector's usual limits still apply to those clients: Claude's access is read-only, and it extends only to the data that you, as the signed-in user, can already see in Pennylane.